**Triage by one question: did the request leave your machine? (Anthropic Go SDK)**

Sorting failures by how far the request travelled tells you what to do next when calling the Claude API from Go.

**Case 1: the SDK refused to send.** The message reads `streaming is required for operations that may take longer than 10 minutes`. It originates in the SDK, which estimates the duration of a non-streaming Messages request from `MaxTokens` and holds back any request whose estimate exceeds 10 minutes. Switching to `client.Messages.NewStreaming()` is the recommended remedy.

**Case 2: the API did not process the request.** Either the SDK could not connect, so nothing was sent, or the reply was 429 Too Many Requests. These are the only two conditions under which the SDK retries certain create methods such as `client.Beta.Agents.New()`, because repeating an unprocessed request cannot yield a duplicate resource.

**Case 3: a create request was sent and the result is unknown.** A server error came back, or the connection dropped or timed out after sending. Those create methods return such an error with no retry, even if the response says `x-should-retry: true`. The resource might exist despite the error. Verify whether it does before you call the method a second time.

**Case 4: a long non-streaming Messages request was sent and nothing came back.** Some networks might drop connections that sit idle for a period, so a request with a large `MaxTokens` and no streaming can fail or time out without any response from Anthropic. For longer-running work, consider the streaming Messages API.